The MindMeister MCP server, which MindMeister's Claude plugin uses to connect an AI assistant to a mind map workspace, has three attachment tools and four image tools:

```
mm_attachments_upload
mm_attachments_list
mm_attachments_delete
mm_images_upload
mm_images_list
mm_images_update
mm_images_delete
```

Both groups offer upload, list and delete; only the image group has an update tool.